Lena freelances on other people's codebases and clones several new ones each month. She used to skim the launch screen that asks whether she trusts a folder, because it listed the project's rules, hooks and settings files. One morning the screen is much shorter, and she suspects something is broken.

Nothing is. The folder trust dialog that Claude Code shows at launch was changed in version 2.1.353 (December 18, 2026). That release reduced it to three items: the folder or repository being trusted, a single warning, and a link to the docs. The lists of rules, hooks and settings files were taken out.

A short dialog therefore says nothing about whether a repository contains hooks or rules. If Lena wants to see them before she answers, she has to look in the project's own files, such as `.claude/settings.json`.